The statement-of-facts (SoF) variant of the chronology skill in Anthropic's claude-for-legal litigation-legal plugin applies a privilege filter by default. When `privilege_posture == B-mixed`, the posture under which entries carry individual privilege flags, both 🔒-flagged and 🔒-review entries are excluded. The reason given is that this variant is intended for eventual external use, so such entries do not belong there until counsel confirms privilege status. A user who wants them included anyway must give an explicit `--include-flagged` acknowledgment, which is captured in the output header as a permanent record.